An app can send several kinds of account email, including a verification message at sign-up, a resend of that verification, a password reset, a sign-in code or magic link, an invite and an email-change message. To audit all of them, triggering each one in the app, the Proxy Mail QA plugin in the Claude marketplace offers the skill `account-email-audit`.